`anthropic.BetaSessionResourceListParams` accompanies the session ID in `client.Beta.Sessions.Resources.List`, the Go SDK call that lists what a Claude Managed Agents session has as resources, mounted GitHub repositories among them. An empty struct is enough. The listed resources come back in the result's `Data`, and each has an `ID`.

```go
listed, err := client.Beta.Sessions.Resources.List(ctx, session.ID, anthropic.BetaSessionResourceListParams{})
if err != nil {
    panic(err)
}
repoResourceID := listed.Data[0].ID
```

That resource ID is the value needed to update a repository's authorization token.